**There's a control on our responsive site that's awkward to hit with a mouse, and it moves when the layout reflows. What's the sturdier way for Claude to operate it?**

Use an element reference, provided the page has a usable accessibility tree. In the browser use tool on the Claude API (`browser_toolset_20260801`), `read_page` and `find` tag each element with something like `[ref_4]`, and Claude can send that tag back as the target:

```json
{ "target": { "type": "ref", "ref": "ref_4" } }
```

Your executor then acts on the node behind the tag. That addresses both of your problems. Reflows and layout shifts make pixel coordinates fragile, while a reference survives them, and a reference lets Claude act on controls that are hard to click with a pointer. It does expire once the tab navigates or its DOM changes materially.